**The 15-minute handoff in Claude Tag setup**

Fifteen minutes is how long the person running Claude Tag setup in the console has to use the code generated in Slack before it expires. When the Slack admin and the person doing console setup are different people, the admin should send the code over right away. This time-limited value is the pairing code, which appears in Claude's reply to `@Claude connect`.